**Adding a private repository that Claude can't reach yet**

A private GitHub repository has to be opened up to Claude before Claude can read it. On the Claude GitHub App installation page, you either allow access to all or specific repositories, or request access from a GitHub organization you don't administer. Once access is in place, you choose the repository a second time. Missing access is the most likely cause when an existing repository, selected from search or pasted as a URL, makes Claude's GitHub integration display "Claude cannot access that resource."